Data handling, identity, and ownership of controls are each affected by the route an organization takes to Claude. One route is direct, from Anthropic; the other runs through the organization's cloud provider. The trade-offs between these two deployment models, and how to choose between them, are a topic of the webinar that Anthropic offers on demand as "Enterprise Readiness: A CISO's Guide to Deploying Claude."